**Q: One team preferred the old Claude in Slack, so we left their channel on Legacy. Now mentions get a notice or nothing at all. Did something break?**

The earlier Claude in Slack app is retired, and the **Claude Tag version** setting lists it as **Legacy (disabled)**. In a workspace paired with your Claude organization, a mention in a channel still set to **Legacy (disabled)** gets a notice or no reply.

To fix it, open the channel's page under **Claude's access > Channels** in the Claude Tag admin settings, go to its **Advanced** tab, and set **Claude Tag version** to **New**. If the channel inherits the setting, make that change on the **Advanced** tab of its workspace's page instead.